**Q: My instinct is that asserting on which tool or agent ran is a bad idea when the architecture is about to change. Does the single-agent-loop-kit agree?**

It does. The Baseline step in Anthropic's single-agent-loop-kit asks for a shared eval that grades the outcome and not the path. The outcome means what changed in the systems and what the user was told; the path means which agent or tool ran. The step's reason is that path checks break the moment the design changes. Since the kit scores every change on the same eval before and after, a check that a particular subagent ran would stop working once that subagent had been turned into a skill in the main agent.